Step 4 of Anthropic's single-agent-loop-kit skill makes a narrow allowance for routers. If no fold has happened yet (no subagent has been turned into a skill and tools in the main agent), the main agent may still be a router told never to answer the user itself. A required field on the new subagent tool can force that router to ask the user for something. The step permits exactly that, in one sentence of the prompt, and has the allowance noted in `change.md`.